**Q: HTTP routes in Simple Chat App (anthropics/claude-agent-sdk-demos)?**

The demo's REST API has five endpoints, all under `/api/chats`:

- `GET /api/chats` lists all chats.
- `POST /api/chats` creates a new chat.
- `GET /api/chats/:id` gets the details of a chat.
- `DELETE /api/chats/:id` deletes a chat.
- `GET /api/chats/:id/messages` gets a chat's messages.

None of the five sends a message. Sending happens over the app's WebSocket at `ws://localhost:3001/ws`, with a message of type `chat`. The Express server in `server/server.ts` handles both the REST routes and the WebSocket, and it runs on http://localhost:3001.